During code review of a travel-booking agent, a teammate removes two of the four reuse markers from the request, reasoning that each one probably carries a fee. The author asks whether that saves anything.

Those markers are prompt caching breakpoints on the Claude Messages API, meaning `cache_control` fields on blocks, and they are free. How many a request contains has no effect on pricing. The bill comes from three things:

- content written to the cache, at 25 percent above base input price for the 5-minute lifetime
- content read from the cache, at a fraction of base input price that differs by model
- regular input tokens for anything uncached

What matters is the amount of content cached and read. The team should decide where breakpoints go by which sections stay stable, since the markers carry no charge.